Claude Cowork is best tried first on something from the user's own to-do list. A suitable task is spread across several tools, takes several steps, or needs real work on the computer. To begin, the user starts a new task, sets the working folder (where Cowork reads context and saves its output), and describes the result they need.